**Q: Which plans get screen control in the Claude Code CLI? We're on Team.**

Team is covered, with extra conditions. The feature is called computer use, and it lets Claude open apps, click, type, and see your screen. In the Claude Code CLI it is available for Pro, Max, and Ultra plans, and it is in public beta for Team and Enterprise plans.

On Team and Enterprise, two more things must be true. You need Claude Code v2.1.336 or later, and an Owner must turn on computer use for your organization. Check your version, then ask an Owner whether it has been switched on. Whatever the plan, the CLI feature also requires macOS 14 or later and an interactive session.